**Q: How much detail did Steph Soderborg put in her prompt when she had Claude Tag search Slack for feature requests?**

She supplied three things: the search targets, a one-sentence definition of a match, and a pasted example of the output she wanted, which was a seven-entry list from a previous launch. Soderborg is on Anthropic's product strategy and operations team, and Claude Tag is the product that lets her message Claude in Slack. Anthropic's August 28, 2026 article describes this as her regular habit. She works with Claude in a private channel and sends full instructions up front, including where to search, what counts as a match, and usually an example of the output format.